Claude Code contribution metrics, introduced by Anthropic in beta on January 29, 2026, are enabled in three steps:

1. Install the Claude GitHub App for the organization.
2. Go to Admin settings > Claude Code and toggle on GitHub Analytics.
3. Authenticate to the GitHub organization.

After that, metrics begin populating automatically as the team uses Claude Code.